A bootcamp instructor worries that students who use a coding assistant will finish an exercise without understanding any of the edits. The StockPilot workshop in Anthropic's anthropics/cwc-workshops repository (Code with Claude 2026) addresses this through a file. Its `.claude/CLAUDE.md` tells Claude Code to "explain-then-edit": Claude Code still makes the change a participant asks for, but it shows the reasoning first. The workshop says Claude Code is there to help participants iterate and especially to learn as they work. The instructor can also hand out the prompts the workshop suggests, which ask for understanding, such as "explain the F1 transcript" (F1 is one of the eval tasks) and "what does list_low_stock return and why is that expensive?". The file sits in the `agent-decomposition/` folder that students work in.